**Q: We haven't set up any group settings or a default yet. If I switch Claude Code managed settings to `rbac_groups` mode today, does everyone lose their settings?**

They keep them. When there are no RBAC (role-based access control) Group settings and no default settings, a switch to `rbac_groups` mode through `POST /v1/organizations/claude_code/managed_settings/configuration` copies the organization settings into a new default. The copy happens in the same write as the mode change, so members keep the settings they had.

Treat that default as a one-time copy: it doesn't follow later changes to the organization settings. If the copy can't be made, the request returns `400` and changes nothing. All of this belongs to the Claude Code Managed Settings API, which is in beta, open to Claude Enterprise organizations only, and requires the header `anthropic-beta: ce-claude-code-managed-settings-2026-10-06`.